**Q: I see `thinking_mismatch_allowed` in a Messages API response. A mismatch means the block got stripped, doesn't it?**

No, this entry type means the block stayed. In the beta Messages API, a `thinking_mismatch_allowed` entry in `input_transformations` reports a `thinking` or `redacted_thinking` block that failed the conversation check and was shown to the model anyway, because that check is not enforced for this request. Removed blocks are reported under a different type, `thinking_dropped`.

The `reason` on a `thinking_mismatch_allowed` entry is always `prefix_binding_mismatch` today. That covers two situations: the conversation before the block differs from the one it was created in, or the block carries no record of a conversation on a model that requires one. The array requires the header `anthropic-beta: thinking-binding-controls-2026-08-01`.